Synced plugins in Claude Code are the plugins that come from your Claude account. A plugin is a package of skills, MCP connectors, commands, and agents, and one that you add from the Plugins page in claude.ai or the Claude desktop app is saved to your account. That makes it available in Claude Code with no second installation. Plugin management from the Claude Code command line includes these synced plugins.